**Are custom tools the only way to extend a Managed Agents agent?**

*I thought anything beyond the basics meant writing a custom tool. A coworker mentioned an "MCP toolset" and I don't know what that is.*

Custom tools are one of three extension patterns in Managed Agents. The other two are `resources=` mounts and MCP toolsets. An MCP toolset points the agent at an external server that implements the Model Context Protocol (MCP), and the agent calls the tools hosted on that server. In the Python SDK, the agent definition passed to `client.beta.agents.create` names the server and then enables its toolset:

```python
mcp_servers=[{"type": "url", "name": "github",
              "url": "https://api.githubcopilot.com/mcp/"}],
tools=[{
    "type": "mcp_toolset",
    "mcp_server_name": "github",
    "default_config": {
        "enabled": True,
        "permission_policy": {"type": "always_allow"},
    },
}],
```